Web tool domain lists in Claude Managed Agents multiagent sessions (beta) stack up and never widen access. A roster agent, meaning one the coordinator can delegate to, has its `web_search` and `web_fetch` calls bound by three sets of lists: its own `allowed_domains` and `blocked_domains`, those of every agent that called it, and the coordinator's current lists. Allow-lists are intersected, so a domain must pass all of them. Block-lists are combined as a union, so a block on any one of them applies.